After acquiring a smaller airline, a carrier runs the same delay-notice generator in both companies' environments, each with its own identity setup. The developer reused the existing Claude Console registration for the newcomer, and only the original environment can authenticate.

In Idira Secure Workload Access (SWA), these environments are separate trust domains. Each trust domain has its own issuer URL and signing keys, so Workload Identity Federation, which exchanges SWA's short-lived JWT-SVID tokens for Anthropic access tokens, needs one federation issuer for each trust domain.

Look up the second domain's URL through the Secrets Manager API, replacing `acme` with your tenant subdomain and `prod.example.com` with the trust domain name, and setting `TOKEN` to a Secrets Manager access token:

```bash
curl -sS "https://acme.secretsmgr.cyberark.cloud/api/swa/trust-domains/prod.example.com" \
  -H "Authorization: Token token=\"$TOKEN\"" \
  -H "Accept: application/x.secretsmgr.v2+json"
```

Remove `/.well-known/openid-configuration` from the end of `jwt.discovery_endpoints.oidc_discovery_url`, and register the result as a second federation issuer.